An Organization Admin at a chemicals distributor notices a new option for the workspace behind the company's quote-drafting tool. He plans to try switching it off for an afternoon, then put everything back.

The option is Anthropic Human Review. Accepting the terms for Enterprise Frontier Safeguards (EFS, in beta) enables an Organization Admin to turn it off.

His afternoon trial would leave a permanent change. On Claude Models on Google Cloud (Anthropic managed), turning off Anthropic Human Review for a workspace turns on Access Transparency for that workspace. Access Transparency records Anthropic personnel access to the data it covers, and it can't be turned off once it's on. The trigger works one workspace at a time, so the change lands on the quote tool's workspace. If he is unsure whether that workspace already has Access Transparency, his Anthropic account team can tell him.